**Default scopes of in-app Google sign-in**

In-app Google sign-in lets users of Claude Desktop on 3P authenticate to Google Cloud's Agent Platform (formerly Vertex AI) with their Google account. Scopes are the permissions that an app asks for in the Google consent flow. By default, this sign-in requests four of them:

```text
openid
email
profile
https://www.googleapis.com/auth/cloud-platform
```

The request is made in the system browser after the user clicks the button on the **Sign in with Google Cloud** page.